# How to list a Connector's RBAC Role grants with curl

These steps call the List Connector RBAC Roles endpoint of the Claude Connectors API, a beta API for Claude Enterprise organizations only. It shows what each RBAC (role-based access control) Role grants for one Connector.

**1. Pick a credential.** Use an Admin API key that has the `read:connectors` or `read:org_audit` scope. A Compliance Access Key with `read:compliance_org_data` also works, but that scope is accepted only while the Compliance API is enabled.

**2. Send the request.** Set `CONNECTOR_ID` to the Connector's `mcpsrv_` ID and run:

```bash
curl https://api.anthropic.com/v1/organizations/connectors/$CONNECTOR_ID/rbac_roles \
    -H 'anthropic-version: 2026-10-21' \
    -H 'anthropic-beta: ce-connectors-2026-09-16' \
    -H "Authorization: Bearer $ANTHROPIC_API_KEY"
```

Keep the `anthropic-beta: ce-connectors-2026-09-16` line on every call. Without it the API answers `404`, just as it would for an endpoint that does not exist.

**3. Read `data`.** It is an array of `BetaConnectorRBACRole` objects with five fields. `type` is always `connector_rbac_role`. `connector_id` is the connector's ID with the `mcpsrv_` prefix. `rbac_role_id` is the role's ID with the `rbac_role_` prefix, in the same form that the RBAC Roles endpoints list it. `permission` gives the role's level of access, and `granted_via` says where a grant exists.

**4. Fetch the remaining pages.** A response holds 20 entries by default, and the `limit` query parameter accepts any page size from 1 to 100. The response's `next_page` is a string or null. When it is a string, send it unchanged as the `page` query parameter of the next request; the cursor is opaque, so the client should not parse or build it.